SKILL.md, the required instruction file of a Claude skill, is completed by answering three questions, according to the skill-creator guide in Anthropic's plugin-dev plugin. The first asks what the purpose of the skill is, in a few sentences. The second asks when the skill should be used. The third asks how Claude should use the skill in practice, and here all reusable skill contents should be referenced so that Claude knows how to use them.